Every night a museum's cataloguing agent must work through a spreadsheet of new acquisitions plus a GitHub repository of metadata templates. Its tools now run on a museum server, and the developer needs a way to get those inputs onto the disk.

Claude Managed Agents (beta) mounts `file` and `github_repository` resources into the container only in a `cloud` environment, where Anthropic runs that container. A `self_hosted` environment, where tools execute on the developer's infrastructure, gets no such mounting and rejects those resource types.

The replacement has two parts. First, the session carries pointers, such as the spreadsheet's location and the repository address, in its metadata through `sessions.create(metadata={...})`. Second, the museum's own orchestrator reads those pointers, fetches the spreadsheet and clones the repository before it dispatches the work, so that both are in place when the tools start.